Hobbyists describe their tanks to an aquarium-care advisor over very long chats. The developer condenses old history but copies the latest reply forward whole, including the reasoning Claude produced before answering, and wonders whether that is safe.

It is a hazard. In threshold compaction, a beta feature of the Messages API (header `compact-2026-01-12`), a summary in a `compaction` block replaces older context once input tokens reach a trigger. Thinking blocks in the retained turns were written while the full history was still there. On models with preserved thinking, they fail the prefix check once the summary stands in for that history, and the failed check can cause a 400 error.

Before reinserting the assistant turn after the `compaction` block, remove its `thinking` and `redacted_thinking` blocks. Leave text and tool blocks untouched, and drop the turn if it has no content left.